**When starting a Claude Managed Agents session, do I send the whole sandbox config again, or pass the environment object?**

Neither: send only the environment's ID, as a string. In Claude Managed Agents (beta), the environment holds the sandbox configuration and is created once beforehand. The session creation call then points at it through `environment_id`, next to the agent's ID. In the Python SDK, with `agent` and `environment` already created:

```python
session = client.beta.sessions.create(
    agent=agent.id,
    environment_id=environment.id,
)
```

Note that the argument is `environment.id`, not `environment`. You can reuse that same ID string for later sessions, and each of them gets its own isolated sandbox.